**Granting Remote Control or cloud sessions by role**

An Enterprise Owner who wants to decide by role who can use Remote Control and who can use Claude Code cloud sessions has a separate permission for each. An admin switching either feature on in admin settings sees a confirmation step that names the custom roles with the matching permission. Both behaviors date from October 23, 2026, when version 2.1.310 added the permissions to Enterprise custom roles.